**Changing how large an MCP tool result can be in Claude Code**

An MCP (Model Context Protocol) tool result in Claude Code is limited to 25,000 tokens. The unit is tokens, whereas claude.ai and Claude Desktop state their limit in characters. The Claude Code number isn't fixed. When a tool's results call for a different ceiling, the limit can be reconfigured, and the name to use for that is `MAX_MCP_OUTPUT_TOKENS`.